**How many test scenarios does my tool handler need?**

*I wrote code that returns `tool_result` blocks when Claude calls a server tool and my tool together. Will it break when only one kind gets called?*

The same Claude API handler stays correct, with one case to add. A turn containing only client `tool_use` blocks continues exactly as a mixed turn does: run your tools and send their `tool_result` blocks. A turn containing only server tool calls, such as `web_fetch`, needs no `tool_result` from you, since its result blocks are normally in the response already.

The extra case is a server-only turn that comes back suspended, for example with `stop_reason: "pause_turn"`. Re-send that response as-is, with the same tools. Requests that enable Resumable Messages (beta) continue a `pause_turn` response with its resumption token.